The lead-finder skill in Anthropic's Small Business plugin has a tiebreaker for prospects that end up with the same lead score: ties break toward signal recency. A signal is evidence that something is happening at a company right now, such as a permit filing or a leadership change. In the words of the skill's scoring guide, "A trigger from last week beats one from last quarter."